**If I move detail out of `SKILL.md`, should all the code go too, leaving nothing but links?**

No. In the high-level guide pattern for Agent Skills, the starter code stays inline and the longer material moves out. Anthropic's `pdf-processing` example keeps a Python pdfplumber snippet for text extraction under "Quick start" and puts three links under "Advanced features":

````markdown
## Quick start

Extract text with pdfplumber:
```python
import pdfplumber
with pdfplumber.open("file.pdf") as pdf:
    text = pdf.pages[0].extract_text()
```

## Advanced features

**Form filling**: See [FORMS.md](FORMS.md) for complete guide
**API reference**: See [REFERENCE.md](REFERENCE.md) for all methods
**Examples**: See [EXAMPLES.md](EXAMPLES.md) for common patterns
````

`FORMS.md` is the form filling guide, `REFERENCE.md` lists all API methods, and `EXAMPLES.md` shows common patterns. Claude loads any of the three only when it is needed, so plain text extraction can rely on the inline snippet.